**Handling software supply chain risks from the coding environment**

Scanning for security risks across a software supply chain, prioritizing them, and fixing them can all be done without leaving the coding environment, according to the marketplace listing of one Claude Code plugin. The listing describes this as bringing application security scanning "directly into your development workflow." The plugin making that claim is Endor Labs AI Plugins, also titled the Endor Labs Agent Kit.